The developer of a general-purpose chat assistant for a neighborhood library wrote string comparisons to test it, and good replies keep failing because no two are phrased alike. The Claude Cookbook recipe "Building evals" (March 3, 2024) describes this limit: open-ended questions can produce varied answers that cannot be graded with code. One way to score them is human grading, in which a person reads the model's answer, compares it with a golden answer (the reference for scoring) and assigns a score.

Human grading works on almost any task, but it is very slow and expensive, particularly on a large eval, and the recipe advises mostly avoiding eval designs that require it. The recipe also shows model-based grading, where Claude does the scoring from a grader prompt, and applies it to the same open-ended questions.